An agent that needs task budgets and threshold compaction together has to give up message threads on the Claude API. Threshold compaction (beta) is the automatic summary requested with the `compact_20260112` edit, and a thread is restarted by sending that summary in a create request. With task budgets switched on, the summary block might come back with a value in `encrypted_content`, and the API answers a create request holding such a block without storing it. So either omit `thread` from your requests, or stay on the thread and don't send the `task-budgets-2026-03-13` beta header.